A researcher has measured how much token cost drops when an LLM sees fewer tools at once from a Model Context Protocol (MCP) server. So far he has been sending his results to individual maintainers by message and wants a regular place to present them.

The MCP Progressive Disclosure Working Group holds a discussion meeting every week that suits this. The group explores how MCP primitives (tools, resources, prompts and tasks) can be organized beyond flat lists, and its weekly meeting has three purposes: requirements alignment, review of approaches, and experimental findings. His measurements fall under the third. He should not assume a fixed length when blocking his calendar, because the meeting's duration is still to be determined.